**I dropped this half's new framework into the folder, so I assume our /manager-review skill now uses it?**

Don't assume so. Claude Cowork builds a /manager-review skill from the cycle documents that are in the working folder, meaning the performance framework, rating definitions and review template you gave Claude access to in the Claude desktop app. When you replace those documents, ask Claude to update the skill.

If you'd rather not remember each time, a scheduled task can help. For example, a task every Monday at 9am can draft an update to /manager-review when new cycle files are in People/perf-cycle. For a scheduled task to use a folder on your computer, the computer has to stay on and awake with the Claude desktop app open.